**Checking an assumption before I write a helper: on the Claude Tag Slack workspace resource, do the `sources` entries for instructions, model and reply mode all share one set of child attributes?**

Yes. In the Anthropic Terraform provider (public beta), the `anthropic_beta_claude_tag_slack_workspace` resource gives `sources.instructions`, `sources.model` and `sources.reply_mode` an identical list of six nested attributes, all read-only:

- `default`
- `slack_channel`
- `slack_default`
- `slack_grid_channel`
- `slack_parent_channel`
- `slack_workspace`

So `sources.model.slack_workspace` has counterparts at `sources.instructions.slack_workspace` and `sources.reply_mode.slack_workspace`, and the same is true for the other five names. Because the provider is beta pre-release software, Anthropic warns that breaking changes may require configuration updates.